`str_replace` in the Claude API memory tool edits a file only when `old_str`, the text to be replaced, occurs verbatim and exactly once. With zero matches or several, your client-side handler leaves the file unchanged and returns a message starting with "No replacement was performed". For zero matches, the message says `old_str` did not appear verbatim in the path. For several matches, it reports multiple occurrences, lists the line numbers where they sit, and closes with "Please ensure it is unique".